`tool_choice` cannot force Claude to call a specific tool programmatically, that is, from code in the code execution container (`code_execution_20260120` or later). If `tool_choice` names a tool whose `allowed_callers` lacks `"direct"`, the Claude API returns an HTTP 400 `invalid_request_error`. A tool defined with this setting triggers it:

```json
"allowed_callers": ["code_execution_20260120"]
```

Two fixes are available. Add `"direct"` to that tool's `allowed_callers`, or remove the tool from `tool_choice` and let Claude call it from code.